**Extraction pipeline, tool call required on every request, fine on our previous Claude model. Safe to point at `claude-sonnet-5-6`?**

Check it first. Requiring a tool call, as opposed to leaving the choice to the model, is called forced tool use, and it is one of the request settings that can make a Claude Sonnet 5.6 request fail with a 400 error. Tool use in general remains a typical workload for Sonnet 5.6, which lists agentic tool use among the jobs it is built for. The forcing is the part to review.

Before you change the model ID, read "Request requirements" in the Claude Sonnet 5.6 migration guide at https://platform.claude.com/docs/en/models/sonnet-5-6/migration-guide#request-requirements. It covers forced tool use together with other settings that can return a 400, such as prefill and sampling parameters.